S3 Object Lock retention and legal hold settings should be beyond the reach of sessions' signed AWS calls, both for changing them and for bypassing them. The same goes for exporting data, sharing resources, and setting object ACLs or resource policies. You enforce this by leaving those permissions out of the policy for the AWS identity that Claude Code's self-hosted Agent Proxy signs with, since sessions can by default make the calls that this identity is permitted on the hosts in its secrets file entry.